# Handoff ticket: from the tunnel engineer to the Owner

Two roles share the work of adding a tunneled MCP server to Claude Enterprise with **Tunnel OAuth configuration**, the connector setting that holds OAuth URLs. The engineer routes the authorization server through the MCP tunnel first and then gathers the values. An Owner (Owner or Primary Owner) adds the connector. A ticket between them could read as follows.

**What I'm handing over**

- Connector URL, which is the MCP server's tunnel hostname plus its path: `https://docs.abc123.tunnel.anthropic.com/mcp`
- The authentication settings to choose, and the client ID of our own OAuth client
- Issuer, Authorization endpoint and Token endpoint, with paths copied as is from the authorization server's metadata
- Registration endpoint: blank, because we use our own client
- Requested scopes, separated by spaces: `openid docs:read docs:write offline_access`

The metadata lists `offline_access`, so I included it to keep members connected. I checked every value, because none can be edited once the connector exists.

**What you do in claude.ai**

1. Open **Organization settings > Connectors** and remove the server's current connector, if any. Every member then has to connect again.
2. Click **Add** or **Add connector** and pick the custom connector option, with type **Web** if asked.
3. Enter the URL, check or enter the name, and choose the authentication settings.
4. Open **Advanced** if the dialog shows it. With **Sign-in method** set to OAuth, turn on **Tunnel OAuth configuration** under **OAuth client**.
5. Enter the values and the client ID, then click **Add**.

A typo at step 5 can only be fixed by removing the connector and adding it again.